A campground's booking assistant goes unused for most of the night. The first camper to ask something in the morning waits noticeably longer than the ones who follow, although prompt caching is already set up for its long site guide.

Three prompt caching levers on the Claude API target this shape, a slow first request after a quiet spell: pre-warming the cache before a real user arrives, choosing a longer cache duration, and sending keep-alives during the lull. All three are billed, so the developer lists each as costing more and weighs that against a quicker first answer.

Two conditions rule them out. A workload with steady traffic gains nothing from any of the three, which may describe the campground's busy holiday afternoons. A workload with a short prefix (the cached opening part of the prompt) gains nothing either.